# List Agent Versions in the beta Claude API

The Claude API reference on platform.claude.com documents a group of beta endpoints for agents. One of them is named List Agent Versions, and it lists the versions of a single agent. It is documented on the reference page titled "Versions", at `https://platform.claude.com/docs/en/api/beta/agents/versions`.

The endpoint is defined by an HTTP method and a path:

```
GET /v1/agents/{agent_id}/versions
```

The method is GET. The path begins with `/v1/agents`, continues with a placeholder written as `{agent_id}`, and ends with `/versions`. A placeholder in curly braces is a path parameter, meaning a part of the URL that the caller fills in with a real value. Here the value is the identifier of the agent whose versions are wanted.

Because `agent_id` sits inside the path, each call to List Agent Versions concerns one agent, the one named by that identifier. Listing versions for two different agents takes two requests, each with its own `agent_id` in the path.

The word "beta" appears in the address of the documentation page (`/api/beta/agents/versions`), but it does not appear in the endpoint path itself, which starts with `/v1/agents`. The Versions reference page also points readers to an Amazon Bedrock version of the same page.